**A reference like `[ref_2]` won't drive a drag**

Moving a slider handle or reordering a card by dragging depends on positions in the viewport, since drag actions in Claude's browser use tool are coordinate-only. A simple start-to-end gesture names a `from` point and a `target` point in `left_click_drag`, which releases at the end. A custom gesture holds the button with `left_mouse_down` and frees it with `left_mouse_up`, while repositioning the pointer is the work of `mouse_move`. These members of `browser_toolset_20260801` all use the `CoordinateTarget` shape.